**Q: After several rounds of tuning our Claude-powered app against its eval, the held-out score went up a hair. Any improvement is worth merging, right?**

Not if it's within noise of zero. An eval hill-climb (repeatedly changing the app and re-running a fixed eval) is judged on the test-score delta, measured on cases you didn't read while iterating. Treat that delta as noise when the baseline and winner confidence intervals overlap, or when a paired test over cases isn't significant. In that situation, state plainly that the score didn't move and recommend against merging.

Write it up as a null result: "this didn't move the needle, and here's what I'd try with more budget." Your team can do more with that than with a marginal gain presented as a win.